**Worked Example: An Attendee Joins Through an Electron App**

Suppose a developer is building an Electron app in which a user joins a Zoom meeting as an attendee. The developer follows the Join Meeting Pattern, an Electron Meeting SDK example in the partner-built Zoom plugin that is published in Anthropic's knowledge-work-plugins GitHub repository.

The app begins by collecting three things: the meeting number, the display name, and the passcode/credential strategy. Before any SDK call uses the meeting number, the app validates its format, which the pattern lists as an operational check. Because this user is an attendee and is not starting the meeting as host, the app also normalizes role-specific fields for the attendee flow. The pattern asks for this normalization across attendee versus host start flows.

Next, the app ensures that SDK auth has completed. If applying settings before join is supported, it puts the audio, video and share defaults in place ahead of joining. It then calls the join/start meeting API via the meeting service.

After making the call, the app waits for in-meeting callbacks. When they arrive, it initializes the controllers it requires. The pattern's list covers audio, video, chat, share and participants. If this particular app needs only audio, video and the participants controller, those three are the ones it initializes.

Across the example, the five steps ran in the pattern's order: collect inputs, confirm SDK auth, call join/start through the meeting service, wait for callbacks, and initialize the required controllers.